An engineering firm wants Claude to drive its desktop CAD viewer, opening drawings and exporting them, across long sessions that resend a large prompt each turn. Before turning on caching, the developer asks what is particular about this kind of screen-driving agent.

The computer use tool on the Claude API has two prompt caching points.

First, placement. Computer use is declared as a toolset, one entry whose members load as a single definition. Set `cache_control: {"type": "ephemeral"}` on that toolset entry; the breakpoint (the spot where the cached prefix ends) lands after the toolset's definition. A member's `configs` entry does not accept the marker.

Second, screenshots. Their presence affects the messages cache, and switching between requests with images and requests without them invalidates that level.

A request allows four breakpoints. Several markers inside one batch action count separately toward that limit yet act as one, so use at most one per turn.